A company that makes audio tours wants one very long script, about 100K tokens, for a full-day driving route. It currently uses Claude Haiku 4.5 and hopes that running the job as a batch will lift the ceiling.

It will not. Claude Haiku 4.5 and Claude Opus 4.5 have a maximum of 64K output tokens, and the extended output beta, which raises the maximum in batches, is not available for them. Three other models also lack that beta but start higher: Claude Opus 5.6, Claude Sonnet 5.6 and Claude Mythos Preview allow 128K output tokens. Moving the script to Claude Sonnet 5.6 makes a 100K result possible in one request. Since `max_tokens` covers thinking and text together, the thinking and the script must both fit within the 128K.